Before planning on an automatic second model for refused requests, check the model ID you send. Two Sonnet IDs qualify (`claude-sonnet-5-5`, `claude-sonnet-5-6`), as do three Opus IDs (`claude-opus-5`, `claude-opus-5-5`, `claude-opus-5-6`), two Mythos IDs (`claude-mythos-5-1`, `claude-mythos-5-2`) and three Fable IDs (`claude-fable-5`, `claude-fable-5-1`, `claude-fable-5-2`). Those ten are the supported models for server-side fallback, a beta feature of the Claude API and of Claude Models on Google Cloud (Anthropic managed).